A travel-planning assistant moves to a Claude 4.6 model on the Claude API. Afterward it runs its hotel search tool even for simple questions. The system prompt still holds lines that the team added for an earlier model, such as "Always be exhaustive" and "Use your tools whenever you possibly can."

Lines like these are anti-laziness prompting: guidance that encourages a model to be more thorough or to use tools more aggressively. Claude 4.6 models are more proactive than their predecessors and might overtrigger on such instructions, even though previous models needed them.

The migration step is to reduce that guidance. The team goes through the system prompt, cuts or softens each push for extra thoroughness and tool use, and could replace the tool line with something plainer:

```text
Use the hotel search tool when the traveler asks about places to stay.
```